The tool search tool on Claude Platform is a server-side tool: Anthropic runs it, so the API itself performs the search over the tool definitions in the request. It is available on Claude 4.5 and later models and lets Claude load tools on demand from a large catalog. The server-side version is not the only option, because developers can also implement a custom tool search of their own that runs on the client side.